**Worked example: finding the oldest Anthropic Python SDK release that a document application can use**

A team maintains a tool that answers questions about equipment manuals. It sends PDFs and photographs to Claude by URL, requests citations, caches prompts, and submits and deletes message batches. The method is to list the release that introduced each feature and take the latest one.

| Requirement | Release that added it |
|---|---|
| Messages API, generally available | 0.16.0 (2024-02-13) |
| Image inputs in messages | 0.17.0 (2024-03-04) |
| Prompt caching beta | 0.34.0 (2024-08-14) |
| Message Batches API | 0.36.0 (2024-10-08) |
| PDF support | 0.38.0 (2024-11-01) |
| Message batch delete endpoint | 0.43.0 (2025-01-14) |
| Citations | 0.45.0 (2025-01-23) |
| URL source blocks for images and PDFs | 0.48.0 (2025-02-27) |

The latest entry is 0.48.0, so no older release covers the whole list.

Changing the requirements moves the answer. If the tool stopped supplying files by URL, citations would become the limit and the floor would fall to 0.45.0. Without citations as well, batch deletion would set it at 0.43.0. Batch creation and batch deletion arrived three months apart, which makes the second easy to overlook.

Two rows carried extras. Version 0.16.0 also allowed a message response to be passed in request params. Version 0.34.0 shipped streaming helpers for prompt caching alongside the feature, which was a beta in that release.